**A game server known only by its number**

Players in a gaming community share their leaderboard as a numeric address, `203.0.113.7`. The developer of the clan's stats agent puts that first among the permitted sites and gets this 400 message:

`allowed_domains.0: IP addresses are not supported; provide a plain hostname like "example.com"`

The prefix locates the problem: the list is `allowed_domains`, and `0` is the zero-based position, so the first entry. Claude Managed Agents accepts no IP address in `web_search` or `web_fetch` domain lists, whether IPv4, IPv6, bracketed or numeric shorthand such as `127.1`. Rewriting the number in another notation does not help, and `blocked_domains` follows the same rule. The entry must be the site's domain name, as in this Python `configs` item:

```python
{"name": "web_fetch", "allowed_domains": ["stats.example.com"]}
```